**Before-and-after study: following the model ID through a migration to Claude Managed Agents**

One string, `claude-opus-5-6`, changes location when a Python agent leaves the Messages API for Claude Managed Agents (beta).

**Before.** The ID accompanies every turn, along with the tool list and the growing history:

```python
response = client.messages.create(
    model="claude-opus-5-6",
    max_tokens=1024,
    messages=messages,
    tools=tools,
)
```

**After.** The ID is part of the agent definition, which is also the home of the system prompt and tools:

```python
agent = client.beta.agents.create(
    name="Task Runner",
    model="claude-opus-5-6",
    tools=[{"type": "agent_toolset_20260401"}],
)
```

Defining the agent is the first of three stages. The second starts a session with `client.beta.sessions.create()`. The third reads events from `client.beta.sessions.events.stream()` while the task goes out through `client.beta.sessions.events.send()`. The `messages` array has no counterpart in the client, since the session keeps the history and nothing has to be resent.

**Values the `model` field can take.** Managed Agents supports these models, grouped by family.

Opus spans both generations, with `claude-opus-5-6`, `claude-opus-5-5` and `claude-opus-5` in the 5-series and `claude-opus-4-8`, `claude-opus-4-7`, `claude-opus-4-6` and `claude-opus-4-5-20251101` in the 4-series.

Sonnet offers `claude-sonnet-5-6`, `claude-sonnet-5-5`, `claude-sonnet-5` and the 4-series `claude-sonnet-4-6`.

Haiku has two entries, `claude-haiku-5-5` and `claude-haiku-4-5-20251001`.

Fable is represented by `claude-fable-5-2`, `claude-fable-5-1` and `claude-fable-5`.

Mythos includes `claude-mythos-5-2`, `claude-mythos-5-1`, `claude-mythos-5` and `claude-mythos-preview`.

Two of the 4-series IDs end in a date, the Opus 4.5 and Haiku 4.5 entries.